**Where do I buy Claude API credits, and how long until I can use them?**

You buy them in the Claude Console, and they're available immediately after purchase. You need to be logged in with an Admin or Billing role. The steps are:

1. Log in to the Console with an Admin or Billing role.
2. Open the Billing page at platform.claude.com/spending/billing.
3. Click "Buy credits."
4. Enter the amount of credits you want and confirm.

That Billing page also shows your organization's available credit balance and credit usage. Choose the amount with some care, since credit purchases are non-refundable and credits expire one year from the purchase date.